**Q: Someone told me language models forget things the way people forget the middle of a grocery list. Is that a real thing, and does it have a name?**

It's called the serial position effect, and psychologists have studied it for over a century. Items at the beginning of a list benefit from primacy, because they get rehearsed more. Items at the end benefit from recency, because they are still fresh. The middle gets neither advantage, so recall plotted against position forms a U-shaped curve: high at both ends and low in between. Large language models exhibit the same pattern across their context window, the span of text a model works with at once. That makes position worth considering whenever you write a long prompt for Claude.